**We already seed the random number generator in our Claude eval, so the setup is deterministic, right?**

Not necessarily, since unseeded randomness is only one of several sources of run-to-run variance unrelated to the system under test. The others to look for are unordered iteration that reaches the model or the grader, paths that depend on a timestamp, and stochastic simulators running without a fixed seed. If your runner builds a prompt from files listed in arbitrary order, for instance, the input can differ between runs despite your seed. Pin the seeds, including the simulator's, and sort anything whose order matters. For sampling parameters, use the ones you intend for production.